Take an image of 2,000 by 1,500 pixels: Claude Haiku 5.5 counts about 2.5 times as many visual tokens for it as Claude Haiku 4.5 does, so large images cost more. Text grows too, since the same words become more tokens on the newer model. Numbers carried over from the older model are unreliable for both reasons. The remedy is to recount prompts for Claude Haiku 5.5, then revisit cost estimates and each `max_tokens` limit.